**`items.tools.custom.permission_policy`**

`items.tools.custom.permission_policy` is the read-only permission policy for a custom tool in the Anthropic Terraform provider's `anthropic_beta_agents` data source (public beta). Its description states: "Permission policy for this tool. Can be absent when none was set, which means always_allow." The policy's nested attributes are `always_allow`, `always_ask` and `auto`.

```
items.tools.custom.permission_policy
  always_allow
  always_ask
  auto
```